A finance controller at a company under audit keeps getting requests bounced back without understanding what she did wrong. Armanino built its document request tool with this kind of confusion in mind. As Anthropic's case study describes it, the tool uses Claude to automatically generate a formal note explaining why a submitted document is incorrect, along with detailed guidance for the client. Previously, auditors wrote these rejections by hand. AJ Yawn, Armanino's Partner in Charge for Product and Innovation, set the bar for the feature: "We needed this Claude-powered experience to act like a seasoned auditor." A client in her position receives an explanation and direction on what to send.